Marek, a freelance developer, signs in with one account for client work and another for his own projects, and he runs Claude Code with telemetry off. A script that picks up an earlier conversation now stops whenever he has changed sign-ins in between.

Claude Code 2.1.359 (January 5, 2027) introduced account-switch checks that apply when telemetry or feature flags are off. In that case, `claude -p` began stopping before it continues another account's session, unless `--allow-account-switch` is passed. If Marek intends the switch, he adds the flag to his script:

```bash
claude -p --continue --allow-account-switch "Summarize the remaining work"
```

Sessions in the terminal got a question instead of a stop. Under the same condition, Claude Code began asking before a terminal session continues on another account. Setting `CLAUDE_CODE_DISABLE_ACCOUNT_DIALOG=1` turns that question off.